**My understanding is that we should agree on what success means before a Claude Cowork pilot even begins. Correct? And what counts as a usable goal?**

That is correct. Anthropic's guide "Deploying Claude across your organization" advises defining success among the relevant stakeholders before the pilot starts. The test it applies to a goal is whether it can be measured. Its contrast is direct: "Hours saved per week" is measurable, and "Transformation" is not. For a Claude Cowork pilot, then, the stakeholders should settle on a target of the first kind ahead of time, so that there is something concrete to evaluate the results against.